**Q: I want to try different wall thicknesses on a bracket. If I let Claude for Manufacturing loose in Fusion, will it overwrite my original model?**

It won't, according to the plugin's README. The skill involved is `design-space-explore`, which generates a batch of CAD variants directly in Autodesk Fusion by applying changed parameters to the model you already have open. The README says it never touches the base model and never designs from scratch, so an existing model has to be there to begin with.

There is a check up front as well. The skill first tests whether the thing you want to vary, such as wall thickness, actually drives the geometry. If it doesn't, the skill stops before generating anything.